A skill whose name begins with "claude" or "anthropic" breaks Anthropic's rules, since both prefixes are reserved. Putting XML angle brackets (< >) in the skill's YAML frontmatter is barred for security reasons. Executing code there is prohibited as well, as the YAML is read with safe parsing. All three prohibitions make up the "Forbidden" list for skill frontmatter in Anthropic's Complete Guide to Building Skills for Claude.